**Q: I maintain a community MCP SDK under my own GitHub account. Does the MCP SDK Working Group have authority over it?**

It does not. The MCP SDK Working Group does not govern third-party or community SDKs that live outside the modelcontextprotocol organization on GitHub (github.com/modelcontextprotocol). An SDK hosted under a personal account, like yours, is outside that organization and therefore out of the group's scope.

The working group's mission concerns the official Model Context Protocol SDKs: keeping them consistent, conformant, and current with the specification. Its scope does include evaluating proposals to add new official SDKs, a decision that needs working group consensus followed by Core Maintainer approval.